**After our Claude Desktop migration from a cloud provider to Claude Enterprise, one of my desktop extensions is installed but switched off, and my API key is missing. Did something break?**

That's expected behavior. Desktop extension settings marked sensitive, such as API keys, aren't migrated. When you had typed a value into such a setting, Claude installs the extension, leaves it off, and notifies you. Go to **Settings > Desktop app > Extensions**, type the value again, and then turn the extension on. Check the extension's tools as well: the on/off switches of a desktop extension's tools don't migrate, so you set those again after the migration.